The Brand Voice plugin, according to its Claude marketplace listing, searches across Notion, Google Drive, Confluence, Gong, Slack and meeting transcripts. From what it finds there, it distills the strongest brand signals into a single source of truth. The listing says that the plugin then applies those signals to every piece of AI-generated content.